**How to wire a Python pod to the Claude API with Workload Identity Federation**

These steps assume a self-managed Kubernetes cluster and an existing federation rule, the Anthropic resource that decides which cluster-signed tokens Workload Identity Federation (WIF) will exchange for an Anthropic access token.

**1. Align the audience.** Project a service account token into the pod, mounted at `/var/run/secrets/anthropic.com`. The rule should always require `audience`, and the projection must carry the same value so that default-audience tokens get rejected by Anthropic.

```yaml
- serviceAccountToken:
    audience: https://api.anthropic.com
    expirationSeconds: 600
    path: token
```

**2. Set the container environment.** The first variable points at the mounted token file, and the rest identify the Anthropic resources.

```yaml
env:
  - name: ANTHROPIC_IDENTITY_TOKEN_FILE
    value: /var/run/secrets/anthropic.com/token
  - name: ANTHROPIC_FEDERATION_RULE_ID
    value: fdrl_...
  - name: ANTHROPIC_ORGANIZATION_ID
    value: 00000000-0000-0000-0000-000000000000
  - name: ANTHROPIC_SERVICE_ACCOUNT_ID
    value: svac_...
  - name: ANTHROPIC_WORKSPACE_ID  # required when the rule covers multiple workspaces
    value: wrkspc_...
```

**3. Call the API.** With the Anthropic Python SDK, construct the client with empty parentheses; it picks up those variables.

```python
import anthropic

client = anthropic.Anthropic()

message = client.messages.create(
    model="claude-opus-5-6",
    max_tokens=1024,
    messages=[{"role": "user", "content": "Hello, Claude"}],
)
print(next(block.text for block in message.content if block.type == "text"))
```

**4. Leave renewal to the SDK.** It rereads the file from disk whenever it performs an exchange and refreshes the Anthropic access token automatically.

**5. Check failures in the Console.** A rejected exchange shows only `401` `authentication_error` with `Authentication failed`. The deny reason appears in the Claude Console's authentication history, at `platform.claude.com/keys/workload-identity?tab=history`.